A Slack Developer Program sandbox is a free Enterprise Grid org for testing, with admin rights and fake users and channels. Anthropic's Slack × Claude Managed Agents quickstart recommends building the bot there instead of in a company workspace. It is found under Developer Program → Sandboxes and is not the "agent quickstart". After joining the program, activating by email and accepting the ToS, you click Provision Sandbox, pick empty or pre-loaded, and finish setup from the email invite, becoming Primary Org Owner. Then you name the org, create at least one workspace in it, and create the app against that workspace.